**Async tools in brief, and the runner's limit**

Async tools, a Messages API feature, allow Claude to continue working during the time a slow tool takes to run. The tool runner, which is the beta SDK helper that automates the tool-use loop, has no support for them. Under the runner, Claude waits for the result of every tool. Using async tools means giving up the runner and writing the loop yourself.